**I've used dbt for years, and I assumed the Claude plugin just gives you a flat list of models and nothing about how they connect or perform. True?**

No, the dbt plugin in the Claude marketplace has more model tools than that. Its tool list includes `get_all_models` and `get_mart_models`, plus `get_model_details`. Three tools are named for relationships between models: `get_model_parents`, `get_model_children` and `get_related_models`. Two more are named for health and performance: `get_model_health` and `get_model_performance`. That makes eight model-related tools. The plugin also has a separate `get_lineage` tool, and its listing names browsing models, sources and lineage among the things you can do directly from Claude.